Someone who wants to see which ads are already working in a market, check reports on their own ad accounts and website analytics, or run their own Meta, Google Ads and TikTok campaigns from Claude can look at Hermoso. Hermoso's entry in the Claude plugin marketplace claims these abilities, including both building and managing campaigns on those three ad platforms, and research into any market.